The `name` of an `anthropic_service_account` can't be shared with another service account that isn't archived. In the Anthropic Terraform provider, this constraint breaks a forced replacement when the resource has `create_before_destroy`: Terraform makes the new account while the old one is still unarchived, and the creation fails. Supply a different `name` for the new account in the same apply that replaces the old one.